**Code review: adopting App Attest in a Swift app**

The change under review moves an iOS app from an embedded API key to App Attest, so that the device proves the build is genuine and receives a token for the Claude API. It uses the beta Claude for Foundation Models Swift package, which requires the OS 27 betas. The new authentication setting, with a placeholder client ID, is:

```swift
.appAttest(clientID: "clid_...")
```

**On the setting itself.** This is the right entry point. The value should be the client ID from the **Overview** tab of the app integration, the app's registration in the Claude Console.

**On the hand-written attestation helper.** The branch also adds its own code to fetch a challenge and refresh tokens on a timer. Remove it. On first use, the package already requests the challenge from Anthropic, attests the device through `DCAppAttestService`, and swaps the verified attestation for a token. It also obtains new tokens upon expiry.

**On the per-user message allowance.** A comment in the branch assumes the token reveals which user is calling. It doesn't. App Attest establishes which app is calling and holds no end-user identity, so the allowance has to be implemented by the app.

**On project setup.** The app target still lacks the App Attest capability, which is added in Xcode's **Signing & Capabilities**. Whoever registers the app needs the admin role in the Claude Console organization and the Apple Developer Team ID.

**On testing.** Verify this path on a physical device, and keep API key authentication for the Simulator, which cannot attest.